**`runtimeClass.name` on a `generic` cluster**

`runtimeClass.name` holds the name of the Kubernetes RuntimeClass used for self-hosted Claude Managed Agents sandboxes when `platform` is `generic`, meaning a cluster other than GKE, Amazon EKS or AKS. The cluster must have a RuntimeClass for gVisor or another sandboxed runtime.

```yaml
platform: generic
runtimeClass:
  name: <your-runtimeclass-name>
```

When nodes on an EKS, AKS or generic cluster can't run gVisor or Kata, `runc` is an option. Sandboxes under `runc` share their node's kernel, so they are less isolated.